Consider a production client whose custom tools, the tools your application runs for a Claude Managed Agents agent, are set to `always_ask` or `auto`. Those policies bring approvals, so the client should start from the reference custom tool loop. Calls longer than 325 seconds and languages other than Python, TypeScript and Go lead to the same loop. A session that starts workflow runs calls for a loop that follows runs. When none of the calls needs approval, real users are served by the SDK's session tool runner.